Every time a user opens the file picker in Priya's app, it asks the Model Context Protocol (MCP) server for its resources again. Her workaround is a fixed one-hour cache, which is too long for some servers and too short for others.

The MCP 2026-07-28 `resources/list` result lets the server advise on this through `ttlMs`, a hint for how many milliseconds the client MAY cache the response before re-fetching. It works analogously to HTTP Cache-Control max-age.

Two cases matter. With a positive value, the client SHOULD consider the result fresh for that many milliseconds after receiving the response, so `"ttlMs": 600000` means ten minutes. With 0, the response SHOULD be considered immediately stale, and the client MAY re-fetch every time it needs the result. Priya removes her constant and starts each timer from the moment the response arrives.